**Self-Test: Claude Access from Eastern Europe to South Asia**

These exercises cover three regions in which Claude has supported locations, meaning places where people can access it.

**1. A translator works in Chișinău and a colleague works in Kyiv. Can both access Claude?**
Both can, because Moldova and Ukraine are supported. The six other Central and Eastern European countries with access are Bulgaria, Czechia, Hungary, Poland, Romania and Slovakia.

**2. Under what name is the Czech Republic listed?**
Its entry reads "Czechia (Czech Republic)".

**3. Name the Caucasus countries where Claude is available.**
There are three: Georgia, Armenia and Azerbaijan.

**4. Which five Central Asian countries are supported?**
Uzbekistan, Turkmenistan, Tajikistan, Kyrgyzstan and Kazakhstan all have access to Claude. Together with the Caucasus, that makes eight locations.

**5. True or false: India is the only South Asian country where Claude can be used.**
False. South Asia has seven supported locations. Bangladesh, Bhutan, the Maldives, Nepal, Pakistan and Sri Lanka stand alongside India.

**6. A logistics company has depots in Bucharest, Baku, Almaty and Karachi. At how many can staff access Claude?**
All four qualify, since the depots are in Romania, Azerbaijan, Kazakhstan and Pakistan.

**7. Which landlocked Himalayan countries are included?**
Nepal and Bhutan are both locations where Claude is accessible.